At a used bookshop, volunteers type rough descriptions of donated books, and a small app asks Claude Haiku 5.5 to turn each one into a JSON catalog record. The developer has sketched a side service that would preprocess the record format once and store the result, so the work isn't repeated for every book.

That service isn't needed. With structured outputs on the Claude API, the app supplies a JSON schema that describes the record. The API compiles that schema into a grammar and caches the compiled grammar itself. The first request with the schema takes longer while compilation runs, and later requests are much faster while the grammar stays cached, which is 24 hours from last use.

This compile-and-cache behavior holds for Claude Mythos Preview and every model with a version number of 5.5 or lower, including Claude Haiku 5.5 and Claude Fable 5.2.